Skill 9 (Meta-Framework) of the scientific-problem-selection skill, part of the bio-research plugin in Anthropic's knowledge-work-plugins repository, delivers more than its eight core planning documents. Its package also contains three communication materials: `Presentation_3slides.pptx`, `Summary_1page.pdf` and `Elevator_Pitch.txt`. A reference library rounds it out in the form of `Key_Papers.pdf`, an annotated bibliography of 30-50 papers organized under four headings: Ideation, Technical, Impact and Pivots.